An audit manager whose firm uses Thomson Reuters software hears that the company bought an AI business and asks what the deal means for customers like him. The acquired company is Materia AI. Anthropic's case study on Thomson Reuters, which called the acquisition recent, said it would help drive the company's innovations by bringing agentic AI to CoCounsel for Tax, Audit, and Accounting customers. CoCounsel is Thomson Reuters' AI platform, and Claude in Amazon Bedrock is part of the strategy that powers it.

The innovations in question were ones Thomson Reuters was then exploring with Claude: agent frameworks for complex tax workflows, and computer vision to help editorial teams curate content. Audit is among the three customer groups named, and the statement described what the acquisition would do in the future.